# Worked example: handing a long Slack discussion to Claude Tag

Priya's team has spent a long thread in the public channel #support working out why an export job fails. She wants Claude Tag, which she reaches by mentioning `@Claude` in Slack, to make the fix from #backend.

The discussion is too long to forward, so she pastes the thread's link in #backend with this message:

```text
@Claude read the thread linked below and take over the fix it describes. Post your plan here before changing anything.
```

She picked #backend on purpose. Claude works in the thread where a link is pasted rather than in the linked thread, which means it uses the connections of #backend, and #backend can see the outcome.

Claude answers that it can't read the link. It must be a member of a public channel to read that channel's threads, so Priya goes to #support and runs `/invite @Claude`. Had the discussion been in a private channel, Claude could have read it only from inside that channel, and forwarding the messages would have been her alternative.

With access sorted out, Claude posts its plan. The plan targets the wrong service, and since Priya asked for the plan before any changes, she can redirect Claude before it starts work.

Her correction fixes this one thread and no others. To spare teammates the same mistake, she adds:

```text
@Claude update your memory for this channel so this doesn't happen again.
```

Claude saves the correction and applies it in future threads for everyone in #backend.